An identity architect at a bank corrected the email field for Claude sign-ins in PingFederate, yet tellers still couldn't reach their seats. She had changed one place and assumed the other would follow.

In PingFederate, the SP connection and the outbound SCIM provisioning channel must each be updated independently. In the SP Connection for Claude, under Attribute Contract Fulfillment, the `email` attribute should come from the same LDAP or data store attribute that the outbound SCIM channel uses. If a custom IdP adapter is in place, its contract must include the canonical email attribute, mapped through to the SP connection. She then updates SCIM provisioning to use that same source and triggers a full sync, because an incremental sync leaves existing records unchanged. The fix applies to Claude Enterprise plans and Console organizations with SCIM provisioning.